A tutoring startup upgraded self-hosted Claude Managed Agents to 0.20.0 and attached a new kind of helper to its essay-feedback agents. An unrelated problem now forces a return to the earlier release, and the developer needs those agents to keep accepting new essays afterward.

The helper in question is the session advisor. The old release can't start sessions for an agent that has one, so leaving it attached would block every new feedback session for that agent after the redeploy.

The fix is to go through the agents and remove the session advisor from each one that has it. Timing matters: the developer makes this change while 0.20.0 is still running, before stopping the servers and redeploying the old release on the existing database.